**Headless Claude Code job hit the dangerous-rm check. Any help getting past it?**

Claude Code 2.1.277 improved the dangerous-rm permission prompt with that situation in mind. The prompt now names the specific `rm` command that was flagged, so it is clear which one triggered the check. It also suggests adding a guard of this form:

```
${VAR:?}
```

The changelog gives the purpose of the change as letting headless runs, the ones started with `-p`, recover after the prompt is triggered.